**Usage in new Claude projects (beta)**

*Do threads in the new projects beta count against my plan? I seem to be burning through usage quicker since I started using it.*

Yes, they count. A project on the new version of Claude projects (beta) draws from your plan's usage just as any other use of Claude does.

Parallel work would explain the quicker drop. In the new version, Claude breaks your requests into threads that run side by side in the cloud, and having several threads going at once consumes your usage faster. A project with many threads active at the same moment will therefore use up your plan's usage sooner.